**Our org already has this connector set up, but there are still members waiting on a request for it. If I approve through the API, do we end up with a duplicate?**

You won't get a duplicate. When the organization already has a Connector for the directory listing, Approve Connector Request creates nothing. It approves the waiting members against the Connector that exists. The call is the same one you would use for a connector that isn't enabled yet:

```http
POST /v1/organizations/connector_requests/{directory_connector_id}/approve
anthropic-beta: ce-connectors-2026-09-16
```

Here `directory_connector_id` is the listing's `mcpd_` ID, and the response's `connector_id` is the organization's Connector for that listing. The endpoint is part of the Claude Admin API's Connectors API, a beta for Claude Enterprise organizations only.